Sofia, a systems administrator at a publishing house, has to host a bot that listens to editorial Zoom meetings on a machine with no speakers, no microphone and no screen. She wonders how the program can work with sound there at all.

The Zoom plugin's Linux transcription bot guide (partner-built/zoom-plugin in anthropics/knowledge-work-plugins) supplies a script, `setup-pulseaudio.sh`, that configures PulseAudio for headless operation. It first starts the PulseAudio daemon with `pulseaudio --start --exit-idle-time=-1`. It then loads `module-null-sink` twice through `pactl`, once to create a virtual speaker named `virtual_speaker` and once to create a virtual microphone named `virtual_mic`.

```bash
#!/bin/bash
# Start PulseAudio daemon
pulseaudio --start --exit-idle-time=-1

# Create virtual speaker
pactl load-module module-null-sink sink_name=virtual_speaker

# Create virtual microphone
pactl load-module module-null-sink sink_name=virtual_mic

echo "PulseAudio configured for headless operation"
```

In the guide's Docker deployment, this script runs ahead of the `transcription_bot` binary.